Kenji, a site reliability engineer, has Claude Code running a long build command and wants it out of the foreground. He used to wait it out.

`Ctrl+B` moves running Bash commands and agents to the background. Kenji works inside tmux, so he needs to press it twice.

Afterward he pressed `Ctrl+T` expecting to see the build, and a list of to-do items appeared. That key shows or hides Claude's to-do checklist in the status area, which is separate from the view of background tasks. To see running shells and subagents, he uses this command:

```
/tasks
```

So the three tools split cleanly: `Ctrl+B` backgrounds the work, `/tasks` shows what is running, and `Ctrl+T` toggles the checklist.